**What does Claude Tag actually have to work with once I give it a task in Slack?**

Claude Tag, which is Claude working inside your Slack workspace, starts from three sources. It reads the thread you tagged it in. It can also search your workspace's public channels. Anything outside Slack depends on what your admin has connected, so two channels can give Claude different reach. If you want to know what applies where you are, mention Claude in the channel and ask directly:

```text
@Claude what can you access from this channel?
```

The reply tells you what Claude can reach from that channel.